**`ended_at` on a `MessageBatch`**

`ended_at` holds the time at which processing of a batch ended in the Claude Message Batches API. The field belongs to the `MessageBatch` object and is either an RFC 3339 datetime string or null. It is specified only once processing ends. That point is reached when every request in the batch has arrived at one of four outcomes: succeeded, errored, canceled or expired.